# Memo to the identity team: what our self-hosted Claude Managed Agents server needs for gateway tokens

We plan to run the server with `inference.provider: gateway` and `inference.credentials.supplier: oauth_exchange`, so that our model gateway receives short-lived tokens. Please answer three questions.

**Where is the callback, and how do we authenticate to it?** The server requires the URL of an HTTP callback that returns a signed assertion. It also requires an authentication type. `mtls` needs paths to a client certificate and its private key (`cert_file` and `key_file`). `bearer_file` needs the path of a token file (`token_file`). If we should trust particular certificate authorities for the callback, send us a PEM file for `ca_file`.

**Does the gateway accept the callback's output as is?** If so, we omit the whole `exchange` group, and the server passes the gateway what the callback returns. Otherwise we need the OAuth token endpoint and the grant type, both required for an exchange. Tell us any scopes, and whether the request should be `form` (the default) or `multipart`.

**How do we authenticate to the token endpoint?** A client secret uses `client_secret_basic` or `client_secret_post` plus a `secret_file`. Any use of `exchange.auth` requires our OAuth client ID.

Our draft follows:

```yaml
inference:
  credentials:
    supplier: oauth_exchange
    assertion:
      url: https://assert.example.com/sign
      auth:
        type: bearer_file
        token_file: /run/secrets/callback-token
    exchange:
      token_url: https://idp.example.com/oauth/token
      grant_type: urn:ietf:params:oauth:grant-type:jwt-bearer
      client_id: agents-server
      scope: models.read models.invoke
      auth:
        type: client_secret_post
        secret_file: /run/secrets/oauth-client-secret
```

The two scopes are placeholders that show the syntax: spaces separate them.